In a home-made retry wrapper for a mushroom-foraging newsletter, a declined Claude request is resent only if the refusal includes a credit token, the token passed along with a retry. Drafts refused without one are simply lost.

The client-side refusal fallback middleware in the Claude SDKs (beta) is less strict for non-streaming requests like these. It retries every refusal, whether or not a token came with it, so the newsletter's drafts all get another attempt on the next model in the fallback list.

When a token is present, the middleware sends it with `mode: "best_effort"`. A token that fails therefore doesn't fail the retry. Streaming follows different rules for refusals with no token, so the retry-everything behavior should be counted on only for non-streaming calls.